**Reporting a problem or proposing a change to MCP Apps**

A developer who hits a problem while building interactive UI for an MCP server in Claude, or who has an idea for changing how MCP Apps work, can send that feedback in either of two ways. Opening an issue at `https://github.com/modelcontextprotocol/ext-apps/issues` files it on the ext-apps repository. Sending an email works as well, and the address for that is mcp-apps@anthropic.com.